**Reference: SDK clients and packages for Claude Models on Google Cloud (Anthropic managed)**

Claude Models on Google Cloud (Anthropic managed), the Claude API that Anthropic runs behind a Google Cloud project, has a dedicated SDK client in eight languages. The client is in beta. It takes care of two jobs: resolving your Google credentials, and assembling the base URL from the project, the location and the workspace ID.

Python and TypeScript share the name `AnthropicGoogleCloud`. The remaining six languages each spell the client differently.

| Language | Client | Install |
| --- | --- | --- |
| Python | `AnthropicGoogleCloud` | `pip install -U "anthropic[google_cloud]"` |
| TypeScript | `AnthropicGoogleCloud` | `npm install @anthropic-ai/google-cloud-sdk` |
| C# | `AnthropicGoogleCloudClient` | `dotnet add package Anthropic.GoogleCloud` |
| Go | `googlecloud.NewClient()` | `go get github.com/anthropics/anthropic-sdk-go/v2/googlecloud` |
| Java | `GoogleCloudBackend` | Two dependencies, shown below |
| PHP | `Anthropic\GoogleCloud\Client` | `composer require anthropic-ai/sdk google/auth` |
| Ruby | `Anthropic::GoogleCloudClient` | `gem install anthropic googleauth` |
| Rust | `google_cloud::Client` | Two commands, shown below |

Java projects declare a pair of artifacts at version 3.27.0, through either Gradle or Maven. The Gradle form is:

```kotlin
implementation("com.anthropic:anthropic-java:3.27.0")
implementation("com.anthropic:anthropic-java-google-cloud:3.27.0")
```

Rust projects turn on the `google-cloud` feature of the `anthropic` crate and add `tokio` with two features:

```bash
cargo add anthropic --features google-cloud
cargo add tokio --features macros,rt-multi-thread
```

The install commands follow three patterns. Python and Rust switch on an option of the `anthropic` package. TypeScript, C# and Go name a Google Cloud package in one command, and Java lists its Google Cloud artifact beside the base one. PHP and Ruby install the Anthropic SDK together with a second package, `google/auth` for PHP and `googleauth` for Ruby.